**Q: Our team's plugin catalog is called `_internal`, and Claude Code won't let me add it. It says it "cannot install plugins from a marketplace with this name." Can I fix that on my end?**

Only if you own the marketplace. The message begins:

```text
Cannot add marketplace "_internal": Claude Code cannot install plugins from a marketplace with this name.
```

The `name` in `marketplace.json` has to be valid as the part after `@` in a plugin id such as `my-plugin@my-marketplace`. It may contain only letters a-z and A-Z, digits, `.`, `_` and `-`, and must start with a letter or digit. `_internal` starts with `_`, so Claude Code refuses the add and registers nothing.

The owner changes `name` in `marketplace.json`, for example to `internal-tools`, and adds it again. Anyone else asks the owner to rename it, then adds it again.